**Where to put command files in a plugin**

A hobbyist building her first Claude Code plugin has three prompt files ready and wonders how they become things users can type after a slash. The command-development skill in Anthropic's plugin-dev plugin explains that plugin commands are discovered automatically from the plugin's `commands/` directory, so her task is to place the Markdown files there.

The file name gives the command name, and the location gives the label. A file at `commands/foo.md` becomes `/foo`, labeled `(plugin:plugin-name)`, and `commands/bar.md` becomes `/bar` with the same label. A file inside a subdirectory, such as `commands/utils/helper.md`, is invoked as `/helper` and labeled `(plugin:plugin-name:utils)`. The subdirectory therefore shows up in the label as an extra namespace segment, while the command itself is still named after the file. In the skill's example layout, `plugin.json` sits in the `plugin-name/` folder next to `commands/`.